**What happens to the prompts and reports I submit to Anthropic's model safety bounty? Are they dropped when I'm done?**

Don't count on that. By taking part in the Model Safety Bug Bounty Program, you agree that Anthropic may use, store, share and/or publish all data you submit in connection with the Program, and may do so indefinitely. The agreement covers data submitted to Anthropic, including to its products and services, so it reaches beyond the written report. The stated purposes are Anthropic's safety research, model development and related purposes. Anthropic takes on no further obligation to you for these uses. Your own disclosure rights are narrower: you need Anthropic's express consent to share a jailbreak outside the Program.